**PeakVI troubleshooting: slow training and memory errors**

The troubleshooting table in the scvi-tools skill's PeakVI reference, part of Anthropic's bio-research plugin, lists two issues tied to the size of a scATAC-seq peak matrix. It attributes slow PeakVI training to too many peaks and gives subsetting to the top 50k peaks as the solution. It attributes a memory error to a large peak matrix, and the solution it gives is to use sparse format and reduce the number of peaks.